# Troubleshooting sandbox network behavior in the Python Agent SDK

These entries cover the sandbox settings passed as `ClaudeAgentOptions(sandbox=...)` in the Claude Agent SDK for Python, where the `network` key holds a `SandboxNetworkConfig`.

**WebFetch reaches a domain that the `network` settings were meant to block.** `SandboxNetworkConfig` doesn't restrict the WebFetch tool. Its settings cover sandboxed Bash commands, and they apply when `enabled` is `True` in the parent `SandboxSettings`. Control WebFetch with permission rules. If Bash commands also seem unrestricted, check `enabled`, which defaults to `False`.

**`allowManagedDomainsOnly` is set in code and nothing changes.** That is expected, because the option has no effect via SDK options. It belongs in managed settings. There it causes `allowedDomains` entries and `WebFetch(domain:...)` allow rules from non-managed settings sources to be ignored. Its type is `bool` and its default is `False`.

**A sandboxed dev server on macOS can't listen on its port or connect to localhost.** `allowLocalBinding` defaults to `False`. Turn it on:

```python
sandbox_settings = {
    "enabled": True,
    "network": {"allowLocalBinding": True},
}
```

**An access stays blocked after its path was added to `ignoreViolations`.** The `ignoreViolations` setting has the type `SandboxIgnoreViolations`, which is `dict[str, list[str]]`, and it changes reporting only. Each key matches part of a command, or is `*` to cover every command. Each value is a list of text to match in a violation line. With `{"*": ["/etc/hosts"]}`, violations that mention `/etc/hosts` disappear from the sandbox's violation report, while the sandbox continues to block the access itself. Use the setting to quiet violations that you expect.